A furniture-moving company has grown a patchwork of services in several languages, each asking Claude to turn customer photo notes into inventory lists. The platform lead wants one rule on which failed jobs go back into the queue.

Claude API failures are retryable in three categories: 429, status 500 or higher, and network errors. The Anthropic SDK classes for them are:

| SDK | 429 | >=500 | Network |
|---|---|---|---|
| Python, TypeScript, Ruby | `RateLimitError` | `InternalServerError` | `APIConnectionError` |
| Java | `RateLimitException` | `InternalServerException` | `AnthropicIoException` |
| PHP | `RateLimitException` | `InternalServerException` | `APIConnectionException` |
| C# | `AnthropicRateLimitException` | `Anthropic5xxException` | `AnthropicIOException` |

Jobs that raise these classes can be requeued, and other 4xx failures should not be. One exception belongs in the rule: a 429 caused by a monthly spend cap is not retryable. Java spells its network class with `Io`, while C# uses `IO`.